Two services at a language-tutoring startup use keyless access to the Claude API, and an engineer notices their settings disagree. One rule, made by clicking through the Claude Console, shows 600 seconds. The other, made by a script that never set a lifetime, shows 3,600.

Both values are expected in Workload Identity Federation, where each federation rule sets the scope and lifetime for the tokens it mints. The **Connect workload** wizard prefills `token_lifetime_seconds=600` together with `oauth_scope=workspace:developer`, the scope granting the same access as a workspace API key. Either field can be changed in the wizard when a workload needs something else.

The API has its own default: a request that leaves out `token_lifetime_seconds` gets 3,600 seconds. To make the two match, the engineer states the value explicitly in the script or edits the wizard's prefilled number when creating a rule.